Circleback, a plugin for Claude Code, is used through ordinary questions. Once it is connected, a user asks Claude about their meeting data in natural language. Its marketplace listing suggests four prompts to try: "What did we discuss in last week's product meeting?", "Find all meetings with the engineering team this month", "What action items came out of my call with [client name]?" and "Search my emails for discussions about the API integration project".